Before locking down a script, Ingrid wants to try the setting in which Claude denies anything that would prompt. She taps through the modes in her terminal several times and never lands on it.

That mode is `dontAsk`, and it never appears in the Claude Code CLI's `Shift+Tab` cycle. She has to set it at launch:

```bash
claude --permission-mode dontAsk
```

Other modes join the cycle conditionally. `auto`, where a classifier model reviews actions, appears when auto mode is available to the session, and cycling to it switches modes without a confirmation prompt. When enabled, `bypassPermissions` and `auto` come last in the cycle, in that order. In a session with both enabled, Ingrid passes through `bypassPermissions`, which runs everything without asking apart from a few exceptions, on the way to `auto`.